**Finding out who has admin access in Claude Enterprise**

Admin access granted by Claude Enterprise custom roles runs from a role to a group to a member, so an audit follows that chain. For one person, start at Organization settings > Members to find their groups and trace those groups to their roles. For the whole organization, group membership and role assignments are listed under Organization settings > Groups, and each custom role's admin permissions appear under Organization settings > Roles.